A freelance translator named Hye-jin is moving her Claude work to an account under her new business address, since a Claude account's email can't be changed at this time. She still pays monthly on the old account and wants those payments to stop.

Cancelling a paid Claude plan, whether Pro or Max, is done from inside the account. Hye-jin logs in to the old Claude account and clicks her initials or name in the bottom left corner. From there she navigates to Settings > Billing, finds the Cancellation section and clicks "Cancel."

The cancellation takes effect when the current billing period ends. To avoid a charge for the next period, she needs to do this at least 24 hours before her next billing date.